**Returning from Microsoft's approval page**

After visiting Microsoft's approval page and switching back to the Claude Desktop configuration window, an admin does not need to start the permission check a second time, because the window repeats it automatically. This happens when the approval page was opened through the link in the check's result. The check in question is **Test permissions** for the local Microsoft 365 connector in Claude Desktop on 3P, available from version 20.3155.0.